Rosa runs a small ceramics studio and spends her Sunday evenings logging in to one social network after another to queue the week's announcements. She already works in Claude Code and wonders whether she could handle all of it there.

Postiz addresses this need. It is a social media automation plugin made by Nevo David and listed in the claude.com plugin marketplace. From within Claude Code, it lets a user do four kinds of work: schedule posts, manage integrations (the connected social media accounts), upload media, and track analytics. These functions reach across 28+ platforms.

For Rosa, the setup is to install Postiz and set the `POSTIZ_API_KEY` environment variable. She can then type requests such as "Upload this image and create a post with it on Instagram" or "Show me analytics for my recent posts".